`anthropic.Transport` and `anthropic.ProxiesTypes` are gone from the `anthropic` Python SDK 1.x, as are `anthropic._types.AsyncTransport` and `anthropic._types.ProxiesDict`. Their replacements come from `httpx2`, the maintained fork of `httpx` that serves as the HTTP layer in 1.x. Update the imports and every reference as follows.

| Removed | Replacement |
|---|---|
| `anthropic.Transport` | `httpx2.BaseTransport` |
| `anthropic._types.AsyncTransport` | `httpx2.AsyncBaseTransport` |
| `anthropic.ProxiesTypes`, `anthropic._types.ProxiesDict` | `httpx2.Proxy` |